**Mid-conversation tool changes (beta) and async tools**

Mid-conversation tool changes, a beta feature of the Claude Messages API, work with async tools. A custom tool defined by a `tool_addition` block can have async calls, and a call goes on accepting late results (results sent in a later request) after a `tool_removal` block withdraws its tool. One tool must remain: in any request containing a running result or a late result, the wait tool has to be available after the last message. If it isn't, the API returns a 400 error.